A freelance bookkeeper has written a skill that fills in invoice forms. She wants to test it, and she has found several JSON files with unfamiliar names in her working folders. She needs one place that explains what each file contains.

That place is `skills/skill-creator/references/schemas.md` in the skill-creator plugin, which lives in Anthropic's GitHub repository anthropics/claude-plugins-official. The plugin creates new skills, improves existing skills and measures skill performance, and this reference file defines the JSON schemas it uses. Among them are `evals.json`, which defines the evals for a skill; `history.json`, which tracks version progression in Improve mode; `grading.json`, the output of the grader agent; and `metrics.json`, the output of the executor agent. For each of these four files, the reference gives its location, a sample and a list of fields, so she can look up any file by its name.